**spiffe-helper is running and the token file exists. What do I put in the deployment config so the Anthropic SDK finds everything? (Idira SWA)**

Set five environment variables on the workload. Together they tell the SDK which Workload Identity Federation rule to use and where spiffe-helper writes the JWT-SVID, the short-lived token that Idira Secure Workload Access (SWA) issues to carry your SPIFFE ID.

| Variable | Value |
| --- | --- |
| `ANTHROPIC_FEDERATION_RULE_ID` | Your federation rule's ID |
| `ANTHROPIC_ORGANIZATION_ID` | Your organization's ID |
| `ANTHROPIC_SERVICE_ACCOUNT_ID` | Your Anthropic service account's ID |
| `ANTHROPIC_WORKSPACE_ID` | Your workspace's ID |
| `ANTHROPIC_IDENTITY_TOKEN_FILE` | `/run/swa-agent/anthropic/token` |

The service account here is the Anthropic one that your rule targets, not the pod's Kubernetes service account. The file path must lead to the `token` file in spiffe-helper's `cert_dir`.